# How to suspend a user profile on the Claude API, AWS or Google Cloud

A user profile is the Claude API's record of an entity that a platform serves. To mark its account status as suspended, call the beta Update User Profile endpoint. The `user_profile_id` path parameter identifies the profile to update and looks like `uprof_...`; the commands below read it from `$USER_PROFILE_ID`. The endpoint lists three optional headers: `anthropic-version`, `anthropic-beta` and `anthropic-workspace-id`.

**On the Claude API**, authenticate with an API key as a bearer token:

```bash
curl https://api.anthropic.com/v1/user_profiles/$USER_PROFILE_ID \
    -H 'Content-Type: application/json' \
    -H 'anthropic-version: 2026-10-21' \
    -H "Authorization: Bearer $ANTHROPIC_API_KEY" \
    -d '{"external_user_details": {"account_status": "suspended"}}'
```

**On Claude Platform on AWS**, use the regional host, sign the request with SigV4, and add the session token and workspace ID headers:

```bash
curl https://aws-external-anthropic.$AWS_REGION.api.aws/v1/user_profiles/$USER_PROFILE_ID \
    -H 'Content-Type: application/json' \
    -H 'anthropic-version: 2026-10-21' \
    --aws-sigv4 "aws:amz:$AWS_REGION:aws-external-anthropic" \
    --user "$AWS_ACCESS_KEY_ID:$AWS_SECRET_ACCESS_KEY" \
    -H "x-amz-security-token: $AWS_SESSION_TOKEN" \
    -H "anthropic-workspace-id: $ANTHROPIC_AWS_WORKSPACE_ID" \
    -d '{"external_user_details": {"account_status": "suspended"}}'
```

**On Google Cloud (Anthropic managed)**, the URL names your project, and the bearer token comes from `gcloud`:

```bash
curl https://claude.googleapis.com/v1/projects/$ANTHROPIC_GOOGLE_CLOUD_PROJECT/locations/global/claudeOrganization/invoke/v1/user_profiles/$USER_PROFILE_ID \
    -H 'Content-Type: application/json' \
    -H 'anthropic-version: 2026-10-21' \
    -H "Authorization: Bearer $(gcloud auth application-default print-access-token)" \
    -d '{"external_user_details": {"account_status": "suspended"}}'
```

All three commands carry the same JSON body and the same `anthropic-version: 2026-10-21` header, and every URL ends in `/v1/user_profiles/` followed by the profile ID. What differs is the host, the part of the path before that ending, the way the request is authenticated and, on AWS, the workspace header. Pick the command that matches the platform your account runs on.